**"SyntaxError" when running `agent.py`**

A "SyntaxError" from `agent.py` in Anthropic's Agent SDK workshop (anthropics/agent-sdk-workshop) probably means that the interpreter is Python 3.9 or older. The Python Claude Agent SDK uses `X | Y` union syntax, and that syntax needs Python 3.10 or newer. Check the active version first:

```bash
python --version
```

On a machine with several Python versions installed, call a newer one explicitly, such as `python3.10` or `python3.11`.